A Dutch photographer rents out a house near Alicante and would rather read about landlord insurance in her own language. Her neighbour, also a landlord, prefers Catalan. They want to know which languages they can count on.

For the ARAG Spain connector for Claude, the approved product sources are available in Spanish, Catalan and English. The neighbour's preference is on that list, and the photographer could use English.

Dutch is not among the three. The connector's Claude marketplace listing says that other compatible languages may be supported, on one condition: responses must remain grounded in ARAG-approved documentation. Support for her language is therefore a possibility under that condition and not a promise. The approved material about ARAG Home Rental exists in Spanish, Catalan and English.